Marcus manages Claude Desktop on 3P for an accounting practice. The partners want spending split by client and by team, and he needs to know where to declare those two labels.

The feature is usage tags (beta), labels that an administrator defines and users fill in. He defines them in the `usageTags` setting, an array with one object per tag:

```json
{
  "usageTags": [
    {
      "name": "client",
      "required": true,
      "chatsAndSessions": "required",
      "header": "X-Client"
    },
    {
      "name": "team",
      "values": ["Audit", "Tax"],
      "chatsAndSessions": "optional"
    }
  ]
}
```

Here `client` takes free text, must be filled in to create a project, is required on chats, sessions, and scheduled tasks outside projects, and reaches the model provider in the `X-Client` header. The `team` tag offers a choice of Audit or Tax and is optional outside projects. Tags need Claude Desktop 18.57950.1 or later, and versions before 19.28495.1 ignore `chatsAndSessions` and `header`.